"Nothing wrong" is a legitimate outcome of an eval health audit, the check that an eval is sound before its scores are trusted to pick a Claude model, prompt or configuration. If the cases, harness, metrics and grader hold up and the eval can detect the change being sought, the report says that things are fine. The auditor does not manufacture concerns to fill it.